A freelance web developer has just signed a contract to build for a client whose shop runs on Shopify. She has worked on other e-commerce systems but not this one, and she wants to know whether Shopify itself offers a packaged set of development help she can install, instead of one assembled by a stranger.

It does. Shopify AI Toolkit is a plugin from Shopify, and it is listed in the plugin marketplace on claude.com. The plugin provides 18 development skills for building on the Shopify platform, which is the work her contract describes. Its listing is at https://claude.com/marketplace/plugins/shopify-ai-toolkit, where she can find the install option and a "View source" link to the plugin's source before she decides to add it.